**Defining an isolated assistant for a side task in Claude Code**

To give Claude Code a separate assistant for one kind of side task, a developer writes a markdown file and places it in `.claude/agents/`. The text written in the file's body serves as the assistant's system prompt, while YAML frontmatter above it supplies the name and description and can optionally set a model and tool access. Files of this kind are called subagents, as Anthropic's "Steering Claude Code" article (June 18, 2026) explains.